**Resolving "sessions attached to it that this API cannot delete"**

"Sessions attached to it that this API cannot delete" is the wording of a Claude Compliance API 409 on project deletes in the new projects experience, and a retry returns it again until the cause is removed. For a thread connected to the owner's computer, the owner can disconnect the computer from the thread in Claude, resolve the thread, or delete it; then resend the delete. In most cases the owner can delete the project in Claude instead, though that can also leave some sessions. If neither works, contact your Anthropic representative and include the `request-id` response header.